**Built-in guard and a skipped `settings.read` hook (Claude Code mods)**

Claude Code's built-in guard can skip a mod's `settings.read` hook, the handler that changes or refuses settings reads. This can happen on a Team or Enterprise login or on a managed machine, and it concerns mods that you install yourself or load with `--plugin-dir`. The debug log is where a skip shows up. When the log confirms it, ask your organization's administrator to install the mod as one of the organization's mods.